**Moving to Google Cloud with an older Claude model. Can we skip refusal handling there?**

I believed mid-stream safety stops were an opt-in feature for the newest models.

**Answer:** Keep the handling. Streaming refusals, where a safety classifier stops a response as it streams, are always on in both the Messages API and Managed Agents, and they apply to all models.

For the Messages API, they are available on the Claude API, Claude Platform on AWS, Amazon Bedrock, Amazon Bedrock (bedrock-runtime), Microsoft Foundry, and Claude Models on Google Cloud in both its Anthropic managed and Google managed forms. Your Google Cloud deployment is therefore included.

Managed Agents has narrower coverage: its streaming refusals are in beta, on the Claude API and Claude Platform on AWS.